**Am I correct that the Drata plugin for Claude includes tools for vendor documents and security reviews, not just the vendor records themselves?**

Correct. The Drata plugin in the Claude marketplace handles vendors with six tools, and two of them are `Drata_listVendorDocuments` and `Drata_listVendorSecurityReviews`. Both are list tools, and they are the only listed tools whose names mention vendor documents or vendor security reviews. The other four are named for vendors directly: `Drata_createVendor`, `Drata_getVendor`, `Drata_listVendors` and `Drata_deleteVendor`. Together the six make up a quarter of the plugin's 24 tools. Drata's listing names vendors among the areas whose full lifecycle its MCP server covers inside the Drata platform.